Claude's default prompt cache lifetime of 5 minutes covers loops whose requests follow one another within seconds, and for those loops it is the recommended setting on any model. Such traffic reuses the cached prefix long before it can expire, so the 1-hour duration's higher write price (2x the input price against 1.25x) buys nothing. In Anthropic's test of a small bug-triage agent with no pauses inserted, the default cost about 19% less than the 1-hour setting on Claude Sonnet 5.5 and about 15% to 18% less on Claude Opus 5.5.